When an application will run tool calls itself but wants Anthropic's predefined schemas, with no beta header involved, the Claude API offers several client tool types. They are `bash_20250124` for bash, `memory_20250818` for memory, `text_editor_20250728` or `text_editor_20250124` for the text editor, `browser_toolset_20260801` for browser use, `computer_toolset_20260801` for computer use, and `wait_20261101` for the wait tool, which is part of async tools. Which models accept each one varies by tool and version.